**Q: Don't I need a separate JSON parser before I can feed `ant` list results to `xargs`?**

Not for IDs. The `ant` CLI is built to compose with standard shell tools, and it can do the extraction itself. On a list endpoint, the pair `--transform id --raw-output` prints one bare ID per line: `--transform id` selects the field, and `--raw-output` leaves off the quotes. Tools such as `head` and `xargs` can consume that output directly. This pipeline lists the versions of each Claude Managed Agents agent whose ID the first command prints:

```bash
ant beta:agents list --transform id --raw-output \
  | xargs -I{} ant beta:agents:versions list --agent-id {} --format jsonl
```

Swap the `xargs` stage for `head -1` when you want only the first ID.